**`KeyError: 'prev_page'` on the vaults list. API bug?**

*My Python code parses raw JSON from Claude Managed Agents and checks `body["prev_page"] is None`. Fine for sessions, crashes for vaults.*

That's expected behavior. `prev_page` is the cursor for the previous page, and it appears only on Claude Managed Agents (beta) endpoints that support backward pagination. Currently that means `GET /v1/sessions` alone, where the field is `null` on the first page. Endpoints without backward pagination don't send `null`; they leave the field out entirely, so indexing it raises your error.

If one helper parses several lists, handle both cases:

```python
prev_cursor = body.get("prev_page")  # None if null or absent
```

A `None` from a vaults response then means backward paging is unsupported, while on sessions it means you're on the first page.